**Picking a Sonnet version on Amazon Bedrock with SDK refusal retries**

*We haven't chosen between Claude Sonnet 5.5 and Sonnet 5.6 yet. Having the SDK retry refusals on a backup model is a must, and we're on Amazon Bedrock. Does that decide it?*

It does: Claude Sonnet 5.5 is supported there, and Sonnet 5.6 isn't listed. The feature is client-side fallback, SDK middleware that resends a refused request to the next model in your list. On Amazon Bedrock it's in beta on the Messages API for eight models: Claude Fable 5.1, Mythos 5.1, Fable 5, Mythos 5, Opus 5.5, Opus 5, Sonnet 5.5, and Haiku 5.5. Amazon Bedrock (bedrock-runtime) is listed separately with different models, including Sonnet 5.6, so confirm which one you call.